**Comparison: two statements about controls in Anthropic's Smartsheet story**

Anthropic's customer story about Smartsheet, a work management platform that deployed Claude in early 2026, mentions controls in two places. The two statements come from different parties and describe different things.

**Controls that Smartsheet already had.** The first statement is a customer's account. Ravi Soin, Chief Information & Security Officer at Smartsheet, said: "Routing through Amazon Bedrock meant Claude inherited our existing controls: auditability, data residency, and the access policy as code." Amazon Bedrock is the AWS route through which Smartsheet reached Claude. Soin was describing his own company's setup and what that routing meant for it.

**Controls offered with a plan.** The second statement is Anthropic's listing for the Claude Enterprise plan, which Smartsheet rolled out to every employee. The listing offers security, compliance and admin controls for a whole team, on these terms:

- Seats cost US$20 plus tax each per month, billed annually.
- Usage is charged at API rates, according to what the team uses.
- The buyer makes an annual commitment and takes at least 20 seats.
- Usage limits apply.
- Anthropic may change prices and plans at its discretion.

**How they differ.** Soin names three specific controls and says they were Smartsheet's own, inherited by Claude through Bedrock. The plan listing names three categories of controls (security, compliance and admin), presents them as part of the plan, and attaches a price, a commitment and a seat minimum.